**`document_integrity.result` and `detail` (claude-for-manufacturing geometry estimate)**

`document_integrity.result` is a required enum in the geometry estimate contract of the claude-for-manufacturing plugin. It records whether the Fusion CAD document was checked for unrequested geometry and what came of it, with four values: `clean`, `foreign_geometry`, `not_checked` and `not_applicable`. The last is allowed only where no CAD document was opened, meaning a `hand_entered` estimate or a STEP file read as text. Whenever `result` is anything other than `clean`, the `detail` field is required and states what was found or why the check could not be made. The contract's worked example is clean:

```yaml
document_integrity:
  result: clean
  detail: null
```